Choosing among a percentage coupon, a free shipping threshold, a bundle and no offer on a Shopify store involves two figures: break-even conversion and contribution profit. Both are calculated by a skill in the Claude marketplace plugin Shopify Sales & CRO Skills - Automations.app, which compares expected orders and checks discount stacking as well. That skill is called shopify-discount-profit-calculator.